**Holding modifier keys during a click in the Claude browser toolset**

A click with keys held down is expressed in the Claude Messages API browser toolset as a chord string such as "ctrl+shift", "cmd+alt" or "shift". The chord stays held for the duration of the action. It goes in the optional `modifiers` field, alongside a `target` of type `BrowserClickTarget` (coordinate or element reference) and an optional `tab_id`. Both `left_click` and `right_click` take this set of fields.

```json
{
  "target": {"type": "coordinate", "x": 200, "y": 150},
  "modifiers": "ctrl+shift"
}
```